Producing a photo or an illustration from a prompt is the job of image-generation tools, and Claude does not work that way. Someone who asks whether Claude can produce images gets a split answer: photos and illustrations of that sort are not generated, while diagrams, charts, and interactive visuals made with HTML and SVG are available in beta on Claude web and desktop.